**We only use the API. Can we disable the browser console on self-hosted Claude Managed Agents without breaking our agents?**

Yes. The server serves the console by default, and one setting turns it off. Add `serve: false` to the `console` section of the server's settings file, creating the section if the file has none:

```yaml
console:
  serve: false
```

Then restart your servers. After the restart, the self-hosted Claude Managed Agents server stops serving the console webpage. Agents and sessions keep working through the API, so your applications can continue to use them.